# Design note: plugin placement controls submodule fetching in a Claude Code marketplace

A plugin marketplace is a repository whose `.claude-plugin/marketplace.json` lists plugins for Claude Code. When a user adds the marketplace, Claude Code clones that repository and fetches only the git submodules that hold plugin files. This behavior requires Claude Code v2.1.295 or later. The owner steers it through layout, because the location of each plugin determines which submodules come down.

## Plugin in a subdirectory

Claude Code fetches the submodules found inside the plugin's directory, along with a submodule that contains that directory. A submodule that the plugin needs therefore belongs inside the plugin's directory, and one that it doesn't need belongs outside.

## Plugin at the marketplace root

The root is the directory that contains `.claude-plugin/`. For a plugin placed there, the rule is coarser: once any of the plugin's files refers to a path inside any submodule, Claude Code fetches every submodule in the repository. A large submodule used only by the build would be included, and the remedy is to move the plugin into a subdirectory.

## Making a root plugin's dependency visible

When a root plugin runs a file from a submodule, spell the path out in the plugin's hook or server configuration:

```text
${CLAUDE_PLUGIN_ROOT}/vendor/tool/run.sh
```

Claude Code reads such paths to determine whether the plugin needs the submodules. A path assembled by a script at run time is invisible to it.